June and July 2027 contain the earliest tentative retirement points for four fully supported, Active Claude models on the Claude API and the other Anthropic-operated platforms. Each date reads as "not sooner than." July 24, 2027 is the one for `claude-opus-5`, and June 30, 2027 is the one for `claude-sonnet-5`. June 9, 2027 is shared by `claude-mythos-5` and `claude-fable-5`. Amazon Bedrock and other partner-operated platforms keep retirement schedules of their own.